# Code review: what the security-guidance plugin notices in a new file

A developer with the security-guidance plugin installed asks Claude Code for a helper that restores a cache and archives a folder. Claude writes this Python file:

```python
import os
import pickle

def restore_cache(path):
    with open(path, "rb") as f:
        return pickle.load(f)

def archive(folder):
    os.system("tar czf backup.tgz " + folder)
```

**What matches.** The plugin's per-edit check scans newly written content for known risky strings. Two appear here: `pickle`, in the unsafe deserialization category, and `os.system`, in dynamic code execution. That second category also includes `eval(`, `new Function` and `child_process.exec`. Front-end code would be flagged for DOM injection if it contained `dangerouslySetInnerHTML`, `.innerHTML =` or `document.write`. Editing anything under `.github/workflows/` also draws a warning, because such files can grant repository-level permissions.

**When the warning arrives.** The edit lands first. The check then adds its warning to Claude's context, where Claude sees it on the next step. Although `pickle` occurs twice, a given pattern warns only once for a given file during a session. No model is called, so the check costs no usage.

**What follows.** Pattern matching is the first of three layers. When the turn ends, a model reviews everything the turn changed, in the background. Should Claude commit or push, a deeper agentic review reads the surrounding code.

**What stays out of scope.** An `os.system` call sitting in an older file that Claude does not change is not the plugin's target, since it examines the changes Claude is making. Once a pull request is open, Code Review, the plugin's companion, catches what got through.